Before a film festival's programming team invites the ticketing workspace into its schedule channel, a developer is asked whether Claude's tools in that channel will stay as they are. The developer has a saved list from last month of what Claude could reach there.

That list may go stale. Claude's access in Slack comes in Claude Tag Bundles, named sets of access such as connectors and repositories, and sharing a channel with another workspace changes which Bundles apply in it.

After the share, the developer audits again with the Claude Tag API, a beta open only to Claude Enterprise organizations. No endpoint lists the Bundles of a single channel, so the method is to call List Bundles, list each Bundle's targets, and match each `slch_` ID to a channel or each `slws_` ID to a workspace and its channels. Access that the lists omit gets checked in claude.ai.